A conference planner needs her event's schedule app online before doors open. She wants to know whether Claude, building through a hosting plugin, has tools for previewing the app, releasing it, checking whether the release went through and reading logs.

The Floot plugin's Claude marketplace listing includes these preview, publishing and status tools, which are operations the plugin offers to Claude:

```
get_preview_url
navigate_preview
publish_app
get_publish_status
get_job_status
get_logs
cancel_request
```

The first two names concern the preview, which Floot describes as a live view that updates while Claude works. `publish_app` and `get_publish_status` concern publishing, the step that Floot says the user takes when the app looks right. The remaining three names refer to job status, logs and cancelling a request. Each item on the planner's list has a matching name among Floot's tools.